A gateway that holds back a model's output instead of relaying it on arrival puts long replies at risk of failing on a self-hosted Claude Managed Agents server. The fix is made on the model gateway that you run, and it belongs before the server restart that moves model calls to it. What the gateway has to handle correctly is streaming: each streamed reply is passed on as it arrives.